Two checks about health data belong before any click on the terms. The first is whether the organization has HIPAA readiness switched on, which rules it out. The second is whether it processes protected health information (PHI), because on Claude Platform only organizations without PHI processing gain access by accepting the terms, and a Business Associate Agreement (BAA) with Anthropic makes no exception. Both checks determine access to Enterprise Frontier Safeguards (EFS), which is in beta.